`Could not resolve authentication method` could appear in older Claude Code versions even when valid credentials were configured. Before v2.1.174, a background session assigned to an idle pre-initialized worker could fail with this error. Before v2.1.176, a cloud session that sat idle before being claimed could fail the same way. If the error shows up in a background or cloud session and credentials are already set up, upgrade to v2.1.176 or later, which covers both cases.